**Q: How does the Building Effective Agents Cookbook organize its workflows? One flat list?**

No, it uses two groups. The README of the Building Effective Agents Cookbook, at `patterns/agents` in the `anthropics/claude-cookbooks` GitHub repository, sorts the agent workflows it implements into Basic Building Blocks and Advanced Workflows. Three workflows sit under Basic Building Blocks: Prompt Chaining, Routing and Multi-LLM Parallelization. Two sit under Advanced Workflows: Orchestrator-Subagents and Evaluator-Optimizer. Both categories cover common agent workflows discussed in the blog post "Building Effective Agents" by Erik Schluntz and Barry Zhang, for which the cookbook is the reference implementation.